**How to Read a SigV4 Test Vector in anthropics/sandbox-runtime**

The proxy in Anthropic Sandbox Runtime (`srt`) has a re-signer for SigV4, which is short for AWS Signature Version 4. The test file `test/sandbox/aws-sigv4.test.ts` pins that re-signer using the `aws-sig-v4-test-suite` fixtures in `test/fixtures/aws-sigv4-suite`. Each test vector, a single request together with its expected signing results, has its own directory there. These steps walk through one such directory, with `<name>` standing for the vector's name.

1. Open `<name>.req` first. This is the raw HTTP request to sign.
2. Read `<name>.creq` to see the canonical request that the vector expects.
3. Turn to `<name>.sts`, which contains the expected string to sign.
4. Check `<name>.authz` for the expected Authorization header.
5. Treat `<name>.sreq` as reference material. It holds the expected signed request, and the tests in the repository do not consume it.

The signing inputs stay the same from one directory to the next. Every vector signs with the suite's fixed example credentials, whose key ID reads `AKIDEXAMPLE`, and with these three values:

- Region: `us-east-1`
- Service: `service`
- Date: `20150830T123600Z`

The service name is literally the word `service`. Since the credentials, region, service and date are shared by all vectors, they need to be noted only once, and the five files in a directory carry what belongs to that particular case.